**Trimming two abilities from a Go team's invoice agent**

Engineers at a freight broker write their services in Go. Their invoice-matching agent needs nearly all the standard abilities, but they want web lookups off without rebuilding the list from scratch.

In Claude Managed Agents (beta), the toolset `agent_toolset_20260401` takes a `configs` array, spelled `Configs` in the C# and Go SDKs. It disables specific tools or overrides their settings. Each entry is identified by its `name` (`Name` in C# and Go), which is a built-in tool name such as `bash` or `web_fetch`. An entry also accepts an optional `type` field (`Type` in C# and Go) holding the same value. As JSON:

```json
{
  "type": "agent_toolset_20260401",
  "configs": [
    { "name": "web_fetch", "type": "web_fetch", "enabled": false },
    { "name": "web_search", "enabled": false }
  ]
}
```

Both entries are valid, since the server infers `type` from `name` when it is omitted.